An engineer inherits a large sales coaching service that calls `claude-mythos-5-1` through the Claude API. Some chats return a 400 error saying a thinking block "is bound to a different conversation." He knows that something edits the history, but a dozen modules touch requests before they go out.

The error comes from the preserved thinking prefix check: content before a thinking block changed after Claude produced it, or a thinking block between others was left out or moved. Claude Code can help locate where the code makes that change. He first runs:

```text
claude update
```

Then, inside Claude Code in the service's repository, he runs:

```text
/claude-api preserved-thinking-migration
```

The error text can also name the change, and looking by hand remains an option. After finding it, he stops making the change and sends updates at the end of the conversation.